**Q: Checking my understanding of the Zoom Video SDK for Web: when someone else turns their camera on, my code attaches their video and adds it to the page, and I clean it up myself when they stop or leave?**

That's right. The `peer-video-state-change` payload carries `action` ('Start' or 'Stop') and `userId`. On 'Start', call `attachVideo` on the media stream (`stream`, from `client.getMediaStream()`) and append the returned element to a container. Otherwise, call `detachVideo`. When `user-removed` fires, detach the departed participant's video too. The partner-built Zoom plugin's web reference shows this pattern:

```javascript
client.on('peer-video-state-change', async (payload) => {
  const { action, userId } = payload;
  if (action === 'Start') {
    const element = await stream.attachVideo(userId, VideoQuality.Video_360P);
    container.appendChild(element);
  } else {
    await stream.detachVideo(userId);
  }
});

client.on('user-removed', (payload) => {
  stream.detachVideo(payload.userId);
});
```